**Q: Am I right that the BigQuery REST API creates views through the same endpoint as ordinary tables?**

Yes. Both go through `POST /projects/{p}/datasets/{d}/tables`, where `{p}` is the project and `{d}` the dataset, and only the body differs. The bigquery-api skill in Anthropic's `claude-tag-plugins` repository shows this body for a table, with daily time partitioning on the field `ts` and clustering on the fields `a` and `b`:

```
{"tableReference":{...},"schema":{"fields":[...]},"timePartitioning":{"type":"DAY","field":"ts"},"clustering":{"fields":["a","b"]}}
```

A view is defined by a query rather than by a column list, so you set a `view` object instead of `schema`:

```
"view":{"query":"...","useLegacySql":false}
```

The `view` object takes the place of `schema` in the request; it is not an addition alongside it.